**Q: How do I add people to a Zoom shared space, remove them, and check who's in it?**

All three jobs use one path in the Zoom Team Chat API, `/chat/spaces/{spaceId}/members`, and the HTTP method picks the action. The Team Chat reference in the partner-built Zoom plugin for Claude gives these operations and operation IDs:

```
GET    /chat/spaces/{spaceId}/members  listSharedSpaceMembers
POST   /chat/spaces/{spaceId}/members  addSpaceMembers
DELETE /chat/spaces/{spaceId}/members  deleteSpaceMembers
```

A `GET` lists the shared space's members, a `POST` adds members to it, and a `DELETE` removes members from it. The only placeholder in the path is `{spaceId}`, even for removal. Check the Zoom API Hub operation page for each call's exact scopes before implementing it.